**The full Claude Cookbook**

The Claude Cookbook is a collection of recipes that spans Claude products. Its Agent SDK series, a sequence of Python notebooks for the Claude Agent SDK, is only one part of it. A reader who has finished that series, or whose interest lies in a different Claude product, can turn to the full Cookbook for recipes outside the Agent SDK.